**Shorter install links for plugins in Anthropic's official marketplace**

If the plugin you want to share is listed in Anthropic's official marketplace, an install link for the Claude Code VS Code extension needs only the plugin's name. A plugin from any other marketplace needs that marketplace's source in the link. The reason is the fallback in the `install-plugin` URL: leaving out the `marketplace` parameter selects `anthropics/claude-plugins-official`.

```text
vscode://anthropic.claude-code/install-plugin?plugin=code-review
```